**A rule approved by hand in the middle of the night**

An on-call technician, trying to unblock a stuck job, uses his access to the sandbox gateway to wave through a network rule himself. Next morning, his team lead asks whether the system would notice and when.

The openshell-policy design in anthropics/claude-quickstarts, which runs Claude Managed Agents tools in NVIDIA OpenShell sandboxes, anticipates this. If a person with the gateway certificate approves a rule by hand, `verify-sandbox` is what holds them, at the session's next work item. That command proves the policy the gateway reports for a sandbox right after it is made and each time it is reused or restarted. A reused sandbox that no longer fits is replaced.

Until that next work item, the hand-approved rule is live.